The `hiring-review` skill in Anthropic's employment-legal plugin (claude-for-legal repository) carries an instruction headed "Research before calling exemption." Before treating a role as exempt, Claude is to identify the currently operative salary thresholds, both federal and state, and the duties test or tests that apply to the role. It must cite primary sources and verify currency. The skill notes that several states index their thresholds annually and that several have thresholds tiered by employer size.